# How to send your first file to `POST /v1/files` with curl

These steps upload a file directly to the Claude API at `api.anthropic.com` and read the result.

**1. Put your API key in `ANTHROPIC_API_KEY`.** The command sends it as a bearer token in the `Authorization` header.

**2. Run the upload.** Replace `/path/to/file` with the location of your file.

```bash
curl https://api.anthropic.com/v1/files \
    -H 'Content-Type: multipart/form-data' \
    -H 'anthropic-version: 2026-10-21' \
    -H "Authorization: Bearer $ANTHROPIC_API_KEY" \
    -F 'file=@/path/to/file'
```

The last line fills the form-data parameter named `file`, which takes the file's contents as binary data.

**3. Know which headers are optional.** The Upload File endpoint lists two optional string headers, `anthropic-version` and `anthropic-workspace-id`. The command above sets the first to `2026-10-21` and leaves the second out.

**4. Read the 200 response.** An example for a PDF looks like this:

```json
{
  "id": "file_011CNha8iCJcU1wXNR6q4V8w",
  "created_at": "2025-04-15T18:37:24.100435Z",
  "filename": "document.pdf",
  "mime_type": "application/pdf",
  "size_bytes": 102400,
  "type": "file",
  "downloadable": false,
  "expires_at": "2025-05-15T18:37:24.100435Z"
}
```

Eight fields appear. The `id` identifies the file, and `type` is the string `"file"`. The `filename`, `mime_type` and `size_bytes` fields describe what was stored, here a `document.pdf` of type `application/pdf` that is 102400 bytes long. Two timestamps, `created_at` and `expires_at`, are included, and `downloadable` is `false` in this example.